**Q: In a docstring for the Anthropic Python SDK, is it fine to write "see `tools.md`" when I want users to read more?**

No, a bare file name is what the anthropic-sdk-python contributor guide rules out, and `tools.md` is the very example it uses. The rule in CLAUDE.md is titled "Link, don't name a file."

A docstring should point users at one of two things: a docs page, or the file's GitHub URL. So if the material you have in mind lives in `tools.md`, link to that file's address on GitHub or to the relevant docs page. Docstrings in this repository are Markdown, so the link takes the form `[text](url)`.